My event handler for Claude Managed Agents on Amazon Bedrock only looks for `agent.tool_result` to pick up built-in tool output. Built-in tools always report under that type, don't they?

No. On Amazon Bedrock, the result of a built-in tool call can be either a `user.tool_result` event or an `agent.tool_result` event. A handler that checks only for `agent.tool_result` would miss any result delivered as `user.tool_result`, so handle both types.

This applies in four places: listing a session's events, streaming a session's events, listing a session thread's events and streaming a session thread's events. Whichever of those endpoints your code reads from, it should accept a built-in tool's result under either event type.